**ai-server (OG Ads Manager)**

`ai-server` is a component of OG Ads Manager, a plugin listed in the Claude marketplace. It covers websites hosted on Opus Growth AI Server. The listing names building, editing and publishing sites on the user's own hosting server, deploying a zip, rebuilding Next.js or Vite sites, redirects, blocked paths and headers among its tasks. As with other changes in the plugin, a change to a website is previewed and applies only after confirmation.